`YUVRawDataI420` is the Zoom Meeting SDK class on Linux that exposes raw YUV video data. Its methods, as listed by the Linux reference in the partner-built Zoom plugin (`anthropics/knowledge-work-plugins`), give the dimensions, the plane buffers, the total length, the rotation and the alpha channel:

```
GetStreamWidth()   -> uint32_t  // video width
GetStreamHeight()  -> uint32_t  // video height
GetYBuffer()       -> char*     // Y plane
GetUBuffer()       -> char*     // U plane
GetVBuffer()       -> char*     // V plane
GetBufferLen()     -> uint32_t  // total buffer length
GetRotation()      -> int       // rotation angle
GetAlphaBuffer()   -> char*     // alpha channel
```